Yesterday's picture of what Claude can use in a Slack channel may not hold once a second workspace is in the channel. The named sets of access that Claude Tag calls Bundles apply differently after that step, because sharing with another workspace changes which of them apply there. Teams that grant tools from a pipeline with the Claude Tag API (beta, Claude Enterprise organizations only) should therefore treat shared channels as a separate case in their planning.